A 400 error from a Claude API beta `/v1/messages` request can come from asking for substitute models where the feature is unavailable. Not every model supports server-side fallbacks, the opt-in retry that follows a decline for policy reasons. If the requested model is one that lacks support, supplying a list of fallback models in the `fallbacks` parameter produces that 400 error.